Seat tiers in Claude for Government set each person's spend limits. During setup they are handled in the **Seat tiers** step, which appears in the tenant setup wizard for a tenant with one active organization and in each owner's organization setup wizard when there are more. After setup, the tiers can be viewed or changed in the org view under **People > Tiers**.